**Four misconceptions about interleaved thinking, corrected**

Interleaved thinking on Claude Platform is reasoning that takes place between tool calls, on models such as Claude Opus 5.6. These four beliefs about it are wrong.

*"Claude needs it to make several tool calls in a row."* Chaining works either way. The feature moves thinking to new places in the turn, and a sequence of calls can run with it or without it.

*"Every tool result gets a thinking block."* The feature gives Claude Opus 5.6 the option to think after a result. Since it belongs to adaptive thinking, the model determines which results need more thought.

*"Identical tool calls lead to identical answers."* A made-up stock case shows otherwise. Two runs call `get_record` for product MUG-7 (stock 140, weekly sales 20, 35, 61) and then for supplier SUP-2 (lead time 2 weeks). The run that thought only at the start says that stock should last. The interleaved run works out that 2 weeks of that growth need more than 140 units, and it calls a sell-out in the second week likely.

*"It is a beta everywhere."* Availability is stable on the Claude API, Amazon Bedrock, Amazon Bedrock (bedrock-runtime), Claude Platform on AWS, Claude Models on Google Cloud (Anthropic managed), Claude Models on Google Cloud (Google managed) and Microsoft Foundry. The beta header `interleaved-thinking-2025-05-14` matters for Claude Opus 4.5 and Claude Haiku 4.5. On each of those platforms, these two models interleave only when the beta is paired with the deprecated extended thinking.